**A tool that needs ten minutes**

Ten minutes of work won't fit in most calls. A `bash` call has about 5 minutes, and an MCP tool has about 4, stretching to about 5 when its server keeps streaming the response. Other tools get 325 seconds in the latest SDK version if `EnvironmentWorker` or the session tool runner executes them. The kind of call with no time limit of its own is a custom tool call that your code answers without those two helpers. These limits apply to Claude Managed Agents with async tools (beta).